`agentforce-persona-generate` is a skill in the Agentforce ADLC plugin, listed in the Claude marketplace, for designing the persona of an AI agent. The persona covers identity, voice, tone, behavioral style and guardrails. The skill then encodes it into Agent Script (`.agent` files) or into Agentforce Builder field values, and it runs as four sequenced phases.